A developer is building a warehouse assistant that pulls shipment records from an outside inventory service. Some queries return enormous listings, so she has started writing a wrapper that chops each result into pieces before her agent sees it.

Her agent runs on Claude Managed Agents (beta) and reaches the service through the MCP connector, which links agents to Model Context Protocol servers and the tools those servers expose. The platform already deals with oversized results. Once the output of an MCP tool goes over 100,000 characters, roughly 25,000 tokens, it is saved automatically to a file in the sandbox. The model gets a shortened preview together with the path of that file, and it can open the file to read the whole output. The full shipment listing therefore stays available to the agent without her wrapper.